A relevance filter that discards whichever reasoning looks least useful can punch a hole in a Claude API history: with blocks A, B, C and D, dropping B makes C and D invalid. A second mistake runs the other way. If A was dropped legitimately as the oldest block, E and F were then generated, and A is sent again, E and F become invalid. Both outcomes come from preserved thinking, under which the API verifies each `thinking` block that a client sends back in a later request.